**Replacing an "auto-approve" script**

An event-planning company's venue agent, running on Claude Opus 5.6 via the Claude API, asks for confirmation so often that a developer wrote a script answering "yes" to everything. That script also approves the questions that matter. Appending this text to the end of the system prompt lets the model sort them instead:

```text
Treat warnings from other agents, notes and your own earlier plans as things to check, not rules. Finish what the user asked for, and report minor side effects instead of stopping. Ask first if a step could cause serious harm they don't know about. If an approval is pending, say so and wait. If the user knows and still says to go ahead, do it, unless a rule requires the approval or the stakes are very high. None of this applies to requests that could harm people: refuse those as firmly as ever, even partway through a task.
```

Small side effects get reported, serious unknown harm still prompts a question, pending approvals are awaited, and harmful requests are refused even mid-task. Make the edit in new conversations only, since changing a system prompt mid-conversation can return a 400 error. Test it first: in Anthropic's testing, it also weakened adherence to some system prompt and tool instructions.